A Java worker loses its connection halfway through a Claude Managed Agents session and has to rejoin. The event history covers what already happened, and the SSE stream delivers what happens next, so the worker needs both and may meet the same event in each. The fix is an order of work: read the past events first and collect their IDs, then consume the stream and ignore every ID already collected. This is the reconnect-and-tail pattern, built in the Anthropic Java SDK on the beta `events().list(...)` and `events().streamStreaming(...)` methods under `client.beta().sessions()`.